**`anthropic::Client` and `anthropic::types::messages`**

In the Anthropic SDK for Rust (public beta), `Client` sits at the root of the `anthropic` crate, while the `types::messages` module holds `MessageCreateParams`, `MessageParam` and `Model`. `Client` sends requests to the Claude API, and the other three types are used to describe a message request. One `use` statement imports all four:

```rust
use anthropic::{
    Client,
    types::messages::{MessageCreateParams, MessageParam, Model},
};
```